# Questions and answers: Datadog lookups by identifier

Each answer starts from an identifier and gives the matching Datadog REST endpoint, as documented by the datadog-api skill in Anthropic's claude-tag-plugins repository.

**I have a dashboard URL. How do I read its queries?**
Take the ID from the URL. It is a short alpha string like `abc-def-ghi`, not the title. `GET /api/v1/dashboard/{id}` returns the full JSON, including `widgets[]` and their queries. The list call, `GET /api/v1/dashboard`, gives only lightweight summaries under `dashboards[]`.

**What if I have the token of a shared dashboard?**
A shared (public) dashboard is fetched with `GET /api/v1/dashboard/public/{token}`. Dashboard lists have their own path, `GET /api/v1/dashboard/lists/manual`.

**How does a trace ID become a full trace?**
Search spans with `trace_id:<id>` and sort the results by `timestamp`. Span queries mirror log query syntax, as in `service:web resource_name:"GET /users" @http.status_code:>=500`.

**What can I get from the ID of an SLO (service level objective)?**
`GET /api/v1/slo/{id}/history` reports uptime over a window set by `from_ts` and `to_ts`, both in Unix seconds, and also accepts `target` and `apply_correction`. Status corrections are at `GET /api/v1/slo/{id}/corrections`. Without an ID, try the faceted `GET /api/v1/slo/search` with `query`, `page[size]` and `page[number]`.

**And from an incident ID?**
Todo items come from `GET /api/v2/incidents/{id}/relationships/todos`. Attachments, such as postmortem links, are read and updated through `GET/PATCH /api/v2/incidents/{id}/attachments`. To locate incidents in the first place, pass a `query` like `state:active severity:SEV-1` to `GET /api/v2/incidents/search`. The skill's reference labels all incident endpoints unstable/beta and warns that their shapes may shift.